**Q: "No data" versus "Disabled" on the Claude Console's OpenTelemetry page. Don't both just mean it's broken?**

They mean different things, and neither is the same as **Failing**. The **Delivery** column assigns each destination (an OTLP endpoint that receives your Claude API spans) one of four states: **Healthy**, **Failing**, **No data** or **Disabled**.

**No data** says that the API hasn't attempted a delivery yet. Send a Messages API request in a workspace that the destination covers, then look again. **Disabled** says that the destination isn't receiving spans, and hovering over the word shows the reason. The column can lag by up to a minute, so allow that long before you trust a state after a change.